"Which one should we pick?" asked Hana, whose team was designing a patent-search agent on the Claude API. The agent pulls large filings, holds long discussions with an attorney, and resumes the same case days later. She assumed the three context features were alternatives.

They compose and can be layered, because each addresses a different slice of the problem. Tool-result clearing drops old, re-fetchable tool output, and compaction condenses the conversation into a summary. Both manage what is inside the current context window. The memory tool moves information out of the window into external storage, where it survives across sessions.

The choice depends on which problems the workload actually hits. Hana's agent hits all three: bulky filings call for clearing, long discussions for compaction, and multi-day cases for memory. An agent that finishes each case in one sitting would not face the cross-session problem that memory solves.